Lena manages the allowlist on her company's forward proxy. A gateway administrator set `oidc.use_proxy: true` on the Claude apps gateway (v2.1.227 or later), Lena allowed the identity provider's domain name, and sign-in still fails. Her proxy log shows refused connections to numeric addresses.

With `oidc.use_proxy: true`, the gateway resolves each identity provider (IdP) hostname itself and asks the proxy for that address. Lena therefore allows `CONNECT` to the IP address of the issuer and of every host that the IdP's discovery document names.

The IdP is not the only destination to open. The proxy must also allow the gateway's other outbound requests, such as upstreams (where inference goes), telemetry and Google group lookups.

The behavior differs while proxy-only egress, a separate mode, is active. In that mode the gateway sends the proxy each IdP hostname without resolving it first.